**Q: We run Claude through a cloud provider instead of calling Anthropic directly. Is defining our own tools still a beta thing there, or can we rely on it?**

Defining tools for Claude has stable status, and that applies across these platforms:

- Claude API
- Amazon Bedrock, and also Amazon Bedrock (bedrock-runtime)
- Claude Platform on AWS
- Claude Models on Google Cloud, in both the Anthropic managed and the Google managed offering
- Microsoft Foundry

So whether your team reaches Claude via AWS, Google Cloud or Microsoft, tool definitions (the name, description and input schema that tell Claude about a tool it can call) are listed as stable rather than beta.